A mobile game studio has four agent threads simulating level difficulty under a $20.00 limit. The final figure comes in above $20.00, and the producer files it as a bug.

It is expected behavior for a Claude Managed Agents session budget. Enforcement is a gate before each model request: the platform checks whether the consumed list cost (spend at public list rates) has reached the cap and pauses the thread if so. The request that crosses the cap is allowed to finish. The total can therefore exceed the cap by at most one model request per running thread, which here means up to four requests.

There is a further exception. With async tools, scripts and calls still open at the cap can continue, so the cost can go further past it. The studio should treat `"2000"` (cents) as a bound on new work and set it below any figure that must not be passed.